**Design note: feature choices for a research assistant with async tools**

Our assistant calls the Claude Messages API and runs slow data exports as async tools, meaning that a call can stay running while the conversation continues. We send running results during the work and late results when outcomes arrive, and we declare the wait tool so that Claude can wait.

**Which calls are async.** Only our own export tools are. Server tools, the MCP connector and programmatic tool calling may share a request with async tools, within limits, but none of their calls can be async.

**Advisor tool.** It is supported, with a condition on the advisor's `model`. Whenever a request has the wait tool, a running result or a late result, that model must support async tools, or the request fails with a 400 error. We declare the wait tool from the first request, so the condition applies throughout.

**Output format.** Findings come back through structured outputs. Because a turn can end while an export is still running, a JSON response isn't necessarily the final answer. Our schema therefore has a field stating whether the work has finished. Checking our own list of running calls would serve the same purpose.

**Remaining features.**

| Feature | Status with async tools |
| --- | --- |
| Mid-conversation tool changes | Supported |
| Message threads | Supported with limits |
| Server-side fallback | Supported with limits |
| Inference hooks | Claude Enterprise organizations only |

One thread limit matters for us. Threads are short-lived, and a call lasting minutes can outlive its thread, after which the request carrying the late result returns a 404 error. If most of our late results would meet that error, we send the conversation without `thread`.